**Q: Does Anthropic suggest any finance or law applications for web search on its API?**

Both fields appear among the use cases Anthropic gave when it launched web search on the Anthropic API on May 7, 2025. For financial services, Anthropic suggested building AI agents that analyze real-time stock prices, market trends, and regulatory updates. For legal research, it suggested creating tools that access recent court decisions, regulatory changes, and legal news. Anthropic presented these as examples of a wide range of use cases, across various industries, that benefit from real-time data and specialized knowledge.